**Are environment variables the only way to configure federation?**

*I prefer explicit config over ambient env vars. Options for Claude's Workload Identity Federation?*

Both clients offer an alternative. The Anthropic SDK accepts the federation settings as explicit constructor arguments. The `ant` CLI reads the same environment variables as the SDK, such as `ANTHROPIC_FEDERATION_RULE_ID`, and also takes four flags: `--federation-rule`, `--organization-id`, `--service-account-id` and `--identity-token-file`.

The flags suit a job that runs a single `ant` command. With flags or variables, each command exchanges the identity token again, and by default Anthropic accepts a token with a `jti` claim only once. For several commands, use a federation profile, which caches the access token between them.